Whether the GPL counts an item as a consumer product depends on the typical use of its class, not on the status or habits of the particular user who received it. Tangible personal property normally used for personal, family or household purposes qualifies, even with substantial commercial, industrial or non-consumer uses, unless those are its only significant mode of use. Doubt is settled in favor of coverage. Such consumer products, together with anything designed or sold for incorporation into a dwelling, make up what the GNU General Public License v3.0 calls a "User Product". THIRD_PARTY_NOTICES.md in anthropics/skills carries this text for FFmpeg 7.0.2.